In Anthropic's privacy-legal plugin, part of the claude-for-legal repository, the cold-start-interview skill separates two states of a connector. One that is listed in `.mcp.json`, the file where MCP (Model Context Protocol) connectors are declared, is only "available". One that actually responds is "connected". The skill says that confusing the two "destroys trust". It instructs Claude to mark a connector ✓ only after a test call to a simple MCP tool, such as a list or a search, has succeeded, and never on the strength of configuration alone.